Ramp's building of agent automations has been "surprisingly, very decentralized," CTO Rahul Sengottuvelu said in Anthropic's "Office Hours with Boris Cherny" interview. Some teams maintain certain abstractions. The team behind Inspect, Ramp's internal background agent, maintains one that is a bedrock for a lot of automations. Competing harnesses also exist, and Sengottuvelu said Ramp is okay with that and wants more of it. The approach is to build a great product so other teams are incentivized to build on top of it, while keeping a culture of not preventing anybody from doing what they want.